**Post-mortem: a prompt rewrite that seemed to win on cost and speed**

*Summary.* A team compared its current system prompt with a rewrite, using an eval of its Claude API support assistant. The first report showed the rewrite as cheaper and faster. An audit traced the result to three measurement faults in the runner, and the claim was withdrawn.

*Fault 1: estimated tokens.* The runner divided character counts by a constant to get token numbers. Estimates of that kind can be wrong by enough to flip a cost comparison. The runner now records input, output, cache-read and cache-write tokens for each row from the `usage` block that the API returns with the response.

*Fault 2: unequal cache state.* The rewrite had been exercised repeatedly just before its scored run, so its prompt cache was warm. The current prompt ran cold. With real `usage` data in hand, the team saw that cache reads made up a much larger share of the rewrite's tokens. When hit rates diverge like this, some of the cost and latency gap reflects the order of the runs. The report now flags any comparison with a material difference in cache-read share.

*Fault 3: a timer around too much code.* The stopwatch started before the runner acquired its concurrency semaphore and stopped after output parsing, with the retry loop inside. The current prompt had met more transient errors during its run, so its retries and backoff sleeps inflated its latency. Model latency now covers only the last request, the one that succeeded. Queueing, retries, sleeps and post-processing appear only in a separate wall-clock figure.